For months a freelance game developer used plugins from a third-party marketplace, one of the catalogs Claude Code installs plugins from. After updating Claude Code from a version older than v2.1.205, he finds that the catalog and everything installed from it no longer load, although he edited nothing.

The timing of a name check explains this. Certain names are reserved for official Anthropic marketplaces and may be used only by repositories from `github.com/anthropics/`. Before v2.1.205, Claude Code checked the name only when the marketplace was added, so an entry registered before its name became reserved kept loading. Claude Code now re-checks reserved names every time a marketplace loads or refreshes. A marketplace holding a reserved name from any other source stops loading, along with its plugins.

Running `claude plugin marketplace update <name>` in the shell confirms the cause by printing `Marketplace "<name>" is registered from an untrusted source`.